One set of FERPA-aligned commitments covers a whole U.S. K-12 school or district because the organization itself is the holder of the terms and privacy agreement. The documents behind this arrangement are the school- and district-level K-12 Terms and Data Processing Agreement, which Anthropic supplies to schools and districts that adopt Claude for Teachers.